**Dismiss session** removes the flag that risk detection put on a session in self-hosted Claude Managed Agents. The flag disappears for everyone in the workspace unless a later review flags the session again. A dismissed session isn't emailed, and it doesn't count toward automatic pause, the option under which risk detection pauses an agent. Only the `admin` role can dismiss a session, and a dismissal can't be undone.